A remote Claude Code session can authenticate through the machine that launched it. If such a session is refused an artifact publish or read for lack of a claude.ai login, the sign-in has to happen on that launching machine. Once you are signed in to claude.ai there, reconnect the session. These steps apply when the launching machine is mentioned in the error `Artifacts need a claude.ai login`.